**`baa_confirmation_required`: resolved in the Claude Console**

`baa_confirmation_required` is a value of `error.details.error_code` that the Admin API can return when you attach a Google Cloud Storage bucket to a workspace for Enterprise Frontier Safeguards (EFS, beta). It indicates that your organization has a Business Associate Agreement (BAA). The remedy is in the Claude Console: turn on EFS there, and select the checkbox about protected health information.